**`oauth.omitResource` (Claude Desktop, third-party deployments)**

`oauth.omitResource` is an option on remote `managedMcpServers` entries, added in Claude Desktop v4.29.0 (2026-10-27) for third-party deployments. It exists for identity providers that reject the OAuth `resource` parameter, which Microsoft Entra ID can do with error AADSTS9010010. The option has three requirements: `oauth.clientId`, an API `oauth.scope`, and exactly one sign-in server. If any of them is not met, Claude Desktop does not load the server.